The desktop extension allowlist for Team and Enterprise organizations limits which desktop extensions (local MCP servers packaged as `.mcpb` files) members install in Claude Desktop, but it shouldn't be relied on alone to control what runs on a computer. It also offers no guard against individuals tampering with local MCP file contents after installation. To turn extensions off on a computer, an IT administrator sets a device key, a setting that a device management tool installs on that machine.